A Claude tool schema can mark fields as required at two levels and attach ranges, formats and defaults. For a note, the outer object demands the text and the author, and the inner author object demands both a name and an email with `"format": "email"`. Priority is optional, runs from 1 to 5 and defaults to 3; public visibility is optional and defaults to False. This is the `save_note` tool's `input_schema` in the Claude Cookbook's Pydantic recipe of April 12, 2024, shown in Python without property descriptions.

```python
"input_schema": {
    "type": "object",
    "properties": {
        "note": {"type": "string"},
        "author": {
            "type": "object",
            "properties": {
                "name": {"type": "string"},
                "email": {"type": "string", "format": "email"},
            },
            "required": ["name", "email"],
        },
        "priority": {"type": "integer", "minimum": 1, "maximum": 5, "default": 3},
        "is_public": {"type": "boolean", "default": False},
    },
    "required": ["note", "author"],
}
```